The beta `mid-conversation-system-clear-at-2026-08-21` adds turn-scoped system messages to the Claude API. With it, a `role: "system"` entry in `messages` accepts `clear_at: "next_user_message"`, which is how a tool loop delivers a per-turn reminder in place of injecting text and deleting it later.

```json
{"role": "system", "content": "Cite the file path for each finding.", "clear_at": "next_user_message"}
```

Availability matches mid-conversation system messages, in platforms and in models: Claude Opus 4.8, 5, 5.5 and 5.6; Claude Fable 5, 5.1 and 5.2; Claude Mythos 5, 5.1 and 5.2; Claude Sonnet 5.5 and 5.6; and Claude Haiku 5.5. Claude Sonnet 5 is excluded.